Two translators at a subtitle studio run the same terminal scripts, yet only one of them has the new major release of `ant`, Anthropic's CLI. The other reinstalled it through Go that morning, saw no complaints, and still has a v1 release.

Her install command uses the old module path, which keeps installing the latest v1 release with no error or warning. Version 2.0.0 of `ant`, the first to use Claude API version `2026-10-21`, lives at a path that includes `/v2`:

```bash
# Before: stays on v1
go install 'github.com/anthropics/anthropic-cli/cmd/ant@latest'

# After
go install 'github.com/anthropics/anthropic-cli/v2/cmd/ant@latest'
```

Go requires the path of a module at major version 2 or later to end in that version, which is why the path moved. Her colleague installs with Homebrew and changed nothing, because the Homebrew command and the release downloads stay the same.